**How MCP arrived at a twelve-month deprecation floor**

The Model Context Protocol's feature deprecation policy took shape over two meetings on consecutive days. Maintainers agreed on the direction at the NYC maintainer meeting on March 31, 2026. The Core Maintainer meeting on April 1, 2026 confirmed it and recorded "formal versioning status and SDK deprecation cycle (direction agreed, mechanics TBD)." SEP-2596, the Specification Feature Lifecycle and Deprecation Policy, was created on 2026-04-17 and is a Process SEP with Final status.

The length of the window was a real question in New York. Participants floated a "one year supported plus one year deprecation" model. The meeting recorded reluctance to promise anything longer, given how quickly the agentic space was moving. There was concern in the other direction too, as the same discussion flagged even that model as a possible burden on SDK maintainers.

SEP-2596 kept twelve months, and it answered the burden concern by defining what the number means. Twelve months is a minimum time for a feature to remain in the Deprecated state, the stage between Active and Removed. Because removal is permitted after that point but never triggered automatically, SDKs are not racing the calendar, and Core Maintainers can leave a feature Deprecated as long as the ecosystem needs.

The figure also lined up with the release rhythm considered at the March 31 meeting, where six-month cycles were discussed. A twelve-month window spans at least two of them, giving SDK maintainers one cycle to deliver migration support and downstream users another to adopt it.

Demand came from the community as well. Discussion #2177 asked when SSE removal would happen, and discussion #1980 asked to sunset a backwards-compatibility requirement that had outlived its purpose. SEP-2596 is preserved as a historical record, so later protocol changes appear in the current specification and changelog instead.